Ravi left a refactor half finished on Tuesday evening, with a dozen files edited and nothing committed. On Wednesday his automated morning review in Claude Code Desktop was full of complaints about that unfinished code.

This is the default behavior. Local scheduled tasks in Claude Code Desktop run against whatever state the working directory is in, including uncommitted changes.

To separate the runs from his work in progress, Ravi can give each run its own isolated Git worktree. The option is set after the task has been created: he opens the task's detail page, clicks the pencil icon to reach the **Edit** form, and selects **Worktree**. The checkbox is available only when the task's folder is a Git repository, so a task pointed at a plain folder of documents cannot use it.